Margit volunteers as treasurer for a neighborhood housing nonprofit, and she has noticed that hiring there falls apart at the handoffs. One person writes the ad, another improvises the first weeks, and the newcomer's questions about rules go to whoever is nearby. She wonders whether one tool could help throughout.

Claude Cowork is shown doing that in the Claude Academy tutorial "Hire and onboard a new team member with Claude," which covers three stages. Before the hire, Claude builds the hiring packet: job post, interview guide and screening rubric. After the hire, Claude plans the first 90 days, beginning with paperwork and setup ahead of day one. Later, when the new development associate asks about keeping a donor's gift card, Claude replies from the handbook. In the tutorial the operations manager makes the hire herself, and Claude supports the work around that decision.